Substitution versus addition is the rule for when cheap tokens save money in a multi-model Claude setup. Substitution means the cheap model does the work in place of the strong one, and it can pay off. Addition means a cheap helper runs alongside a strong lead model, and it never paid in the measured cost-reduction comparisons. The reason is that a strong lead pays roughly an order of magnitude in its own tokens to consume the cheap help.